A frontend developer has built a board where cards slide between columns, but he isn't sure the moves are actually saved. The Kanban scenario (scenario 3) in the Canopy `BUILD_PLAN.md`, from the archived repository anthropics/riv2025-long-horizon-coding-agent-demo, tests exactly this. Canopy is the JIRA-like project management app that the file specifies.

The tester opens a project with an active sprint, goes to the Board view and confirms four columns: To Do, In Progress, In Review and Done. An issue is then created directly from the board with the + button in a column header and dragged from To Do to In Progress, with a check that the animation is smooth. The step that answers his worry comes next: "Verify status change persists (refresh page)". A move that disappears on reload fails the scenario.